**What the setup component can't see: your own CA, Argo CD, and the MCP tunnel stack**

The MCP tunnel stack in Claude Enterprise includes a setup component that stores the stack's certificates in a Kubernetes Secret. An operator who supplies their own certificate authority (CA) and deploys with Argo CD takes on a limitation: the component has no way to compare that CA, or the configured domain, with what the tunnel expects.

The limitation matters when an input changes. If someone edits the CA's Secret or the `tunnel.domain` value and setup then runs, pods that are already serving can receive a certificate that the tunnel doesn't trust. For this reason, `setup.skip` is switched to `true` once the first sync is done, followed by another sync, and it stays there in normal operation.

Skipping is a resting state with four planned interruptions. In each, the operator sets `setup.skip: false`, performs a single full sync, and restores `true`:

1. The CA is being replaced, and the run happens at the sync step of that replacement procedure.
2. The stack is going onto a new cluster.
3. The Secret that the setup component created has been lost.
4. The tunnel ID or domain is new, and the run happens at the sync that corrects the wrong value.

The third case concerns the component's output Secret, which is distinct from the Secret that holds your CA. The CA's Secret has its own rule: it must live outside the Argo CD Application's manifests. Inside them, it is exposed to removal whenever Argo CD prunes or performs a cascading delete.